# Anatomy of One Orchestrated Run on Claude Managed Agents

Follow a single run of Anthropic's internal defect-search benchmark from input to bill, using Claude Opus 5.5 as orchestrator and Claude Haiku 5.5 as subagent.

**Input.** The corpus is about 22 million tokens of Python package source, too much for one context window, so it arrives in 201 parts.

**Setup.** The run uses multiagent orchestration of the `multiagent_20261001` type. One predefined agent serves as the subagent. Inline agents and dynamic workflows are off.

**Delegation.** The orchestrator, at `high` effort, calls the subagent once for each part, with at most 25 calls at a time. The subagent stays at its model's default effort: `medium` for Claude Haiku 5.5, and `high` in the configurations that used Claude Sonnet 5.5. A model working alone instead ran one session per part, each given the findings so far.

**Assembly.** One more session, without subagents, puts the findings together. Every configuration ended this way.

**Bill.** Cost is the list cost of the run's sessions: tokens with prompt caching plus session runtime. Cache duration affects the total, because 1-hour cache writes cost more than 5-minute ones. Runtime was small where it was set aside: under 0.2% of a run's cost for Claude Fable 5.2 working alone, whose figures omit it.

**Outcome.** Over ten runs this pairing averaged F1 0.677 for $47 USD. With Claude Fable 5.1 or Claude Fable 5.2 orchestrating, the Claude Haiku 5.5 teams reached 0.687 ($88 USD) and 0.716 ($85 USD). All three beat Claude Haiku 5.5 alone (0.577, $25 USD), and none reached Claude Sonnet 5.5 alone (0.760, $103 USD), whose individual runs spread from 0.669 to 0.788 for an unknown reason.